Knowing the cloud platform is enough to choose the add-on for the Anthropic Java SDK, which has five of them. Claude Platform on AWS maps to `anthropic-java-aws`, and Claude Models on Google Cloud (Anthropic managed) maps to the beta artifact `anthropic-java-google-cloud`. The other three are named after their platforms: Vertex uses `anthropic-java-vertex`, Bedrock uses `anthropic-java-bedrock`, and Foundry uses `anthropic-java-foundry`. The chosen artifact joins `anthropic-java` in the Java build with a matching version.